The Frameworks Reference (`references/frameworks.md`) in the competitive-analysis skill of the Market Researcher agent plugin ends its list of five industries with Industrial. For that sector it gives two common axis pairs for a 2x2 matrix, a grid of four quadrants formed by two axes: customization × scale, and geographic scope × vertical focus. The plugin is published in Anthropic's GitHub repository anthropics/financial-services.